A recruiting product has Claude fill in job-board forms, and the last step is attaching a résumé. Every attempt to attach the file is refused, although the file exists on disk.

This is the default behavior of the browser toolset, in beta in the Anthropic Python and TypeScript SDKs. The `file_upload` member, the action that Claude calls to upload a file, is off by default. In addition, with no `file_policy` (`filePolicy` in TypeScript), the SDK refuses every upload that gives a path or a document ID.

To allow uploads, the developer enables `file_upload` in `configs`, supplies the required `confirm` approval callable, and passes a file policy: `BetaLocalFilePolicy` in Python or `BetaNodeFilePolicy` in TypeScript. The policy should name one upload directory that holds only the task's files, such as `/task/uploads` containing just the résumé. The driver, which operates the browser, must implement `file_upload` as well.